Arjun buys sensor components for an appliance manufacturer. The supplier agrees to cover patent claims, except where Arjun's company alters the part, combines it with other products or supplies the accused feature itself. He asks counsel whether these carve-outs are normal, and whether they work the same way in Europe.

They are patent indemnity exclusions, a topic that the `/ip-clause-review` skill in Anthropic's claude-for-legal repository (ip-legal plugin) tells Claude to flag in the jurisdiction note of its memo. According to the skill, combinations, modifications and user supply of accused features are standard US exclusions. Their interaction with EU patent law and the UPC is still developing.

On that account, the carve-outs are ordinary for the United States, while the European position is less settled. Claude flags the issue and states the governing jurisdiction, and Arjun's counsel verifies and decides.